**If Claude backs one sentence with two sources while streaming, do both references come bundled in a single event?**

No. When you stream a Messages API response from the Claude API with citations enabled, every citation travels separately. Each one is a `content_block_delta` event whose `delta.type` is `citations_delta`, and that delta holds exactly one citation, which is a pointer to the passage in your document that supports the claim. Two supporting passages therefore mean two events. Your client builds the list itself: take the citation from each event and append it to the `citations` list of the `text` content block that is streaming at that moment. When the block is finished, its list holds everything you appended.